Rafael leads platform engineering at a travel company on a Team plan. He hasn't finished reviewing the outside servers his developers use, and he wants their packaged instructions to stay unavailable after a default changes in January.

He is dealing with MCP skills in Claude Code, which are skills served by Model Context Protocol servers. They turn on by default on January 21, 2027 for Team and Enterprise members who sign in with `/login`. Keeping them off takes two changes before that date:

1. For connectors, an Owner selects **Keep disabled** for **Skills over MCP** in **Organization settings > Connectors**.
2. For other servers, including plugin servers, Rafael sets `disableDirectMcpSkills` to `true` in a managed settings source the company already uses.

If the Owner doesn't see a **Keep disabled** button, connector skills don't change on January 21.